`anthropic-efs-transcripts-check` is the setup-check source identity (a label naming the session's job) on the transcripts role that Claude Platform's Enterprise Frontier Safeguards (EFS) CloudFormation template creates for a customer-held Amazon S3 bucket. Its S3 reach ends at `transcripts/test-setup/*`, where it can write a probe object, list versions and delete. Each probe write must use SSE-KMS with the stack's key and carry `If-None-Match`. The deletion grant, in which `RetentionBucket` is the bucket, reads:

```yaml
- Sid: SetupCheckRemovesItsProbe
  Effect: Allow
  Action: ["s3:DeleteObject", "s3:DeleteObjectVersion"]
  Resource: {"Fn::Sub": "${RetentionBucket.Arn}/transcripts/test-setup/*"}
  Condition:
    StringEquals:
      aws:SourceIdentity: anthropic-efs-transcripts-check
```